**Three abilities for scientists who use AI**

How can a scientist receive analysis help while keeping sensitive data unshared? How should a request be made so that the answer exposes its code, its assumptions and its sources for checking? And once an entire workflow has been delegated, how does one test whether the output deserves trust? These three abilities are the stated outcomes of AI Fluency for Scientists (beta) on Claude Academy.